**We've never touched `disableDirectMcpSkills` in our Claude Code managed settings. What happens if we just leave it alone when the Team and Enterprise default flips?**

On January 21, 2027, MCP skills turn on by default for Team and Enterprise members who sign in with `/login`, except in organizations with a compliance setting such as HIPAA, zero data retention, or customer-managed encryption keys. With `disableDirectMcpSkills` unset, skills from MCP servers other than connectors, plugin servers included, turn on in terminal, VS Code, and local Desktop app sessions running Claude Code v2.1.347 or later.

Setting the key to `true` keeps them off. When you deliver that value through a managed settings file or MDM policy, it also turns off those servers' skills for other sign-ins, such as API keys.